An aquarium-supply retailer is preparing an older agent server version and wants to be sure it can't contact the order tool or its login server with the wrong credentials. Which lists need editing?

The retailer uses workload authorization grants, a beta feature of self-hosted Claude Managed Agents that gets each agent an OAuth access token through a `wag` credential in a vault. For a rollback, collect the host of each `wag` credential and of each authorization server. A credential whose `mcp_server_url` is `https://mcp.example.com/tickets` has the host `mcp.example.com`. Keep those hosts out of two places in the old release: its `mcp` lists and `CMA_MCP__ALLOWED_HOSTNAMES`.

A server may then fail to start because another setting still lists those hosts. In that case, remove the hosts from that setting as well, along with any entry that the removal leaves empty.